Two screens in a bicycle-repair app for iPhone need text from a model: one labels a saved job, and the other walks through a full drivetrain overhaul. The developer wants Apple's on-device model on the first screen and Claude on the second, and he expects to maintain two separate sets of calling code.

One set is enough with Claude for Foundation Models, the beta Swift package for the OS 27 betas. Claude runs through `LanguageModelSession`, the session type of Apple's Foundation Models framework, as any provider does. Calls to `respond(to:)`, streaming, guided generation and tool calling work the same way as with Apple's on-device model.

The choice of model belongs to the app and is made session by session. The overhaul screen passes a `ClaudeLanguageModel` as the `model:` argument of its `LanguageModelSession`, and the label screen gives its own session Apple's on-device model.